**Authenticating a session request with AWS credentials**

AWS credentials authenticate the example curl request that creates a Managed Agents session (beta) on Amazon Bedrock. Four environment variables feed the call: `AWS_REGION`, `AWS_ACCESS_KEY_ID`, `AWS_SECRET_ACCESS_KEY` and `AWS_SESSION_TOKEN`. The key pair goes to `--user`, the token goes in a header called `x-amz-security-token`, and the Region appears in both the host name and the signing string. The signing scheme is AWS SigV4, turned on with `--aws-sigv4`. The lines below show the URL and authentication only, without the other headers or the body:

```bash
curl https://bedrock.$AWS_REGION.amazonaws.com/anthropic/v1/sessions \
    --aws-sigv4 "aws:amz:$AWS_REGION:bedrock" \
    --user "$AWS_ACCESS_KEY_ID:$AWS_SECRET_ACCESS_KEY" \
    -H "x-amz-security-token: $AWS_SESSION_TOKEN"
```